"Where is the update command?" asks a developer on a pharmacy stock-alert service. He installed the Anthropic CLI (`ant`), the shell tool for the Claude API, with its install script months ago. His laptop should now have the newest build, while the nightly build job should stay on one known release.

One script covers both wishes. Running it again upgrades the CLI to the latest release:

```sh
curl -fsSL https://platform.claude.com/install/ant.sh | sh
```

For the build job, he changes the end of the pipe to `sh -s X.Y.Z`, putting the version number he wants in place of `X.Y.Z`. The script then installs that specific version instead of the latest:

```sh
curl -fsSL https://platform.claude.com/install/ant.sh | sh -s X.Y.Z
```

Both forms work on Linux, WSL and macOS without sudo.